**Q: I've already stripped the extra text after my tool results, but Claude occasionally still answers with nothing. What's left to try?**

A continuation prompt, as a last resort. Sending an empty `end_turn` response back unchanged won't help, since Claude has already determined that it's done. Add a new user message and call the Messages API again. In the Anthropic Python SDK:

```python
if response.stop_reason == "end_turn" and not response.content:
    messages.append({"role": "user", "content": "Please continue"})
    response = client.messages.create(
        model="claude-opus-5-6", max_tokens=1024, messages=messages
    )
```

Use this only after fixing the message structure, as you have. One exception matters: if you use async tools and a tool call is still running, don't send this continuation prompt.